**Anti-pattern catalog: assistant content that the Claude API rejects**

**The head start**

*Pattern:* The `messages` list ends with an assistant message that begins Claude's answer, a technique called prefill.

*Consequence:* Claude Mythos Preview and all Claude 4.6 and later models refuse it. The 400 response has `"type": "error"`, an `error.type` of `invalid_request_error`, and the message "This model does not support assistant message prefill. The conversation must end with a user message."

*Replacement:* Finish on a user message. Put the format requirement in system prompt instructions or `output_config.format`, or adopt structured outputs on a model that supports them.

**The incomplete allow-list**

*Pattern:* A tool-use loop keeps only certain content block types before resending the assistant turn, and the list has `thinking` but omits `redacted_thinking`, or omits both.

*Consequence:* The request no longer matches what the API returned and can get a 400 `invalid_request_error`.

*Replacement:* Include both types and leave the blocks untouched.

**The tidy-up**

*Pattern:* Blocks with an empty `thinking` field are removed as noise.

*Consequence:* The same 400 is possible, because empty blocks must also go back exactly as received.

*Replacement:* Resend them.

**The wrong remedy**

*Pattern:* A developer sees a thinking-related 400 and sets `prefix_mismatch_behavior`.

*Consequence:* The error may persist. A message that opens with a position like `messages.1.content.0` and says the `thinking` or `redacted_thinking` blocks in the latest assistant message "cannot be modified" and "must remain as they were in the original response" reports altered blocks. The prefix check is another failure, and its text says that a block is bound to a different conversation.

*Replacement:* Read the message, then fix the code that changed the block at that position.